Exiting cleanly on `SIGINT` or `SIGTERM` takes a few lines in a long-running Python worker for self-hosted Claude Managed Agents (beta). Each signal cancels the worker's task, and suppressing `asyncio.CancelledError` lets the await end quietly. The task wraps `run()` on `EnvironmentWorker`, imported from `anthropic.lib.environments`. Custom tools, such as `my_tool` here, are declared with `@beta_async_tool` from `anthropic`.

```python
async with AsyncAnthropic(auth_token=environment_key) as client:
    worker = EnvironmentWorker(
        client,
        environment_id=environment_id,
        environment_key=environment_key,
        tools=lambda env: [beta_bash_tool(env), my_tool],
    )
    task = asyncio.create_task(worker.run())
    loop = asyncio.get_running_loop()
    for signum in (signal.SIGINT, signal.SIGTERM):
        loop.add_signal_handler(signum, task.cancel)
    with contextlib.suppress(asyncio.CancelledError):
        await task
```